**History tied to a Claude Enterprise sign-in in Claude Code**

A Claude Enterprise organization's policy can keep a computer's history attached to that organization's sign-in. To get past the resulting message in Claude Code, remove the other authentication configuration before logging in: unset every gateway setting, plus any different credential or cloud provider setting. After that, sign in to the same Enterprise organization that set the policy. These steps apply when Claude Code displays `this computer's history stays with an organization's sign-in`.